Timeouts and context wasted on unrelated output are what happen when Claude Code runs an entire test suite after editing a single service, according to Anthropic's May 14, 2026 article on large codebases. The fix Anthropic suggests is to list the relevant test and lint commands in the CLAUDE.md context file of each subdirectory. It suits service-oriented repositories whose directories build and test separately. In a compiled-language monorepo where dependencies run deep across directories, this per-subdirectory scoping is more difficult to achieve, and project-specific build configurations may be needed.